**Q: What makes an adverse event "serious", and who decides?**

The NIH/FDA protocol template in Anthropic's clinical-trial-protocol skill (anthropics/healthcare repository) gives an example definition of a serious adverse event (SAE) taken from the drug regulations, 21 CFR 312.32(a). An adverse event or suspected adverse reaction is "serious" if, in the view of either the investigator or the sponsor, it results in any of these outcomes:

- death
- a life-threatening adverse event
- inpatient hospitalization or prolongation of existing hospitalization
- a persistent or significant incapacity or substantial disruption of the ability to conduct normal life functions
- a congenital anomaly/birth defect

The view of either party is enough. The same definition adds that certain important medical events may be considered serious based on appropriate medical judgment.